The diagnostic summary in the Parameter Fixation Strategy skill, from Anthropic's bio-research plugin, counts and lists a research project's fixed parameters, meaning the choices such as system, question or tool that must stay as they are. It then rates the count: Too Many (>2), Just Right (1-2), or Too Few (0, too broad). The summary also names the primary fixed parameter, the one that matters most, and the reason for fixing it, such as expertise, passion or resources.